**Timeline: Claude for Legal from Launch to Artifacts**

**May.** Anthropic launched Claude for Legal.

**Between May and October 28, 2026.** Legal teams sent requests, and Anthropic reported that the most common were for simpler setup and easier ways to work with colleagues. Over the same period Anthropic added more than 60 legal connectors, including Bloomberg Law, Filevine, Ivo, Legora, and Patlytics.

**October 28, 2026: the artifacts.** Anthropic introduced ready-to-use artifacts for legal work. These interactive tools can be adapted with a team's own data and connectors and shared with colleagues across the business. Anthropic said they work best when connected to the systems legal teams already use: professionals can ask Claude to tailor an artifact to their team, and connectors bring in playbooks or research sources without manual uploads.

**October 28, 2026: the funding.** Anthropic said it was funding two kinds of recipient: public interest groups building access-to-justice artifacts, and legal education programs teaching future lawyers to build with Claude. It described the access-to-justice work as building on the Oxford Justice Innovators Programme, a 12-month program it has with the Oxford Institute of Technology and Justice and Microsoft to support up to 10 innovators expanding access to justice.

**October 28, 2026: the community.** Anthropic announced that it was launching the Legal Ambassadors Program, where legal professionals who build with Claude can share their work and learn from each other. Interested professionals were invited to join a waitlist.

**Still to come as of that date.** Anthropic said more artifacts were on the way from Legora and Orrick.